"Our bot only sends people to help pages," a support team lead at a payments startup complained to her director. "Is there anything that actually fixes the problem for them?" The director had been reading about Lorikeet, whose plugin is listed in the Claude marketplace on claude.com, and pointed to how the company positions its AI agents. Lorikeet says the agents are built on a unique architecture with two areas of focus. One is flexibility. The other is "the ability to take actions to solve customers' problems (not just tell them to self serve) in the most challenging circumstances." That second point addresses the team lead's complaint directly, since Lorikeet contrasts taking action with redirecting customers to self-service. The director noted that this is Lorikeet's own claim about its architecture.